A head of people wants to gather her facts before starting a plan for hiring abroad. Step 1 of the `international-expansion` skill, in the employment-legal plugin of Anthropic's claude-for-legal repository, shows what she will be asked. It has Claude put all intake questions in a single block and wait for responses before proceeding.

The first group covers the expansion: the country, the roles, the hires planned in the next 12 months and when the first person must start. The second covers the current state: whether a local legal entity exists, whether an EOR (employer of record) provider has been used or is being considered, whether tax or finance is looped in, and whether there is outside employment counsel in the country. The third asks whether this is a long-term commitment or a market test, and which executive sponsor makes the structure decision.